# Decision guide: where does each OpenTelemetry setting go in the Anthropic Ruby SDK?

The Anthropic Ruby SDK exposes its OpenTelemetry tracing settings under the name `open_telemetry` in two places: the client constructor and the options of an individual request. Choose by asking what you want to control.

**You want to name the tracer provider for a client.** The tracer provider is the OpenTelemetry object that creates spans, the timed records that make up a trace. Pass a hash to the `open_telemetry:` option of `Anthropic::Client.new` and set `tracer_provider:` in it.

**You want to set the content mode.** This setting also lives in the constructor hash, one level deeper. Write `content_mode` inside the nested `traces` hash, and give the value as a Ruby symbol such as `:content`.

```ruby
client = Anthropic::Client.new(open_telemetry: {tracer_provider: OpenTelemetry.tracer_provider, traces: {content_mode: :content}})
```

**You want one client with tracing switched off.** Replace the hash with `false`:

```ruby
quiet_client = Anthropic::Client.new(open_telemetry: false)
```

**You want to label a call with a conversation ID.** Use `request_options` on the call itself:

```ruby
message = client.messages.create(
  model: "claude-opus-5-6",
  max_tokens: 1024,
  messages: [{role: "user", content: "Hello, Claude"}],
  request_options: {open_telemetry: {conversation_id: "conv_42"}}
)
```

| Goal | Location | Value |
|---|---|---|
| Tracer provider | `Anthropic::Client.new` | `open_telemetry: {tracer_provider: ...}` |
| Content mode | `Anthropic::Client.new` | `open_telemetry: {traces: {content_mode: :content}}` |
| Tracing off | `Anthropic::Client.new` | `open_telemetry: false` |
| Conversation ID | `request_options` of a call | `{open_telemetry: {conversation_id: "conv_42"}}` |